**One service sends both beta and ordinary batches. How do I keep the params classes straight?**

*Both flows in my Claude Java SDK code say `BatchCreateParams`, and I can't tell by reading a method which one it means.*

Read the import line, because that is what decides. The beta and non-beta params classes for Message Batches share their names, so only the package separates them. Match the package to the client path that the code calls:

```java
// for client.messages().batches()
import com.anthropic.models.messages.batches.BatchCreateParams;
```

```java
// for client.beta().messages().batches()
import com.anthropic.models.beta.messages.batches.BatchCreateParams;
```

Putting each flow in its own Java class keeps one import per file. `BatchResultsParams` also keeps its name in the beta package, so check its import the same way.